**No resumption token came back. Is the turn finished?**

*My loop on Claude's Resumable Messages beta exits when there's no `available` token. I've been treating that as "done", but I'm not sure it always is.*

It isn't always. A missing `available` token in `stop_details.resumption` means you need to read `stop_reason`:

- A value like `end_turn` tells you the turn ends.
- With `max_tokens`, `server_timeout` or `pause_turn`, the resumption object has some other type, for instance `unavailable`. Handle it as a stop with no token.
- `model_context_window_exceeded` also belongs with responses that have no token.

Three more values need their own handling: `tool_use`, `refusal` and `schema_enforcement_failed`. Branch on the stop reason after the loop exits.